On Google Cloud (Anthropic managed), the beta Remove a Telemetry Destination Workspace endpoint is reached through `claude.googleapis.com`. The URL names the Google Cloud project and continues with `locations/global/claudeOrganization/invoke` before the usual Claude API path. The bearer token comes from `gcloud auth application-default print-access-token`.

```bash
curl https://claude.googleapis.com/v1/projects/$ANTHROPIC_GOOGLE_CLOUD_PROJECT/locations/global/claudeOrganization/invoke/v1/organizations/telemetry_destinations/$DESTINATION_ID/workspaces/$WORKSPACE_ID \
    -X DELETE \
    -H 'anthropic-version: 2026-10-21' \
    -H "Authorization: Bearer $(gcloud auth application-default print-access-token)"
```